Two teammates hit the same wall in one afternoon: the Claude Code VS Code extension shows `This session is still open somewhere else` in place of the prompt box, meaning another Claude Code process holds the conversation.

Dana really does have it open elsewhere. If it is running in a terminal, she exits `claude` there. If it is in another VS Code window, she closes the conversation in that window.

Luis has checked every terminal and window and finds nothing open. His fix is to wait about 10 minutes, because a process left from before the VS Code extension restarted usually ends within that time.

Both of them click **Open here anyway** only after the other process has ended, since using a conversation in two places can mix up its messages.